**`kubectl create secret generic` for an Agent Proxy token**

`kubectl create secret generic` stores a bearer token for Claude Code's self-hosted Agent Proxy when the proxy runs in Kubernetes. The Secret contains the value alone. Run this in your own Bash terminal, replace `<context>` and `<namespace>` with the proxy's cluster context and namespace, and paste the token when the command waits:

```bash
read -rs TOKEN && [ -n "$TOKEN" ] && printf 'Bearer %s' "$TOKEN" | kubectl --context '<context>' -n '<namespace>' create secret generic example-api-token --from-file=example-api-token=/dev/stdin; unset TOKEN
```

On success it prints `secret/example-api-token created`.